`claude-fable-5-2`, `claude-sonnet-5` and `claude-opus-4-8` are the three deployments that the Claude Security GitHub Action needs on Microsoft Foundry, each deployed under its own model name. The Marketplace terms are accepted at the first deployment. Claude Fable 5.2 runs the scan unless `model` names another model, Claude Sonnet 5 runs supporting steps, and Claude Opus 4.8 is the fallback in a Fable scan.